The beta header `managed-agents-2026-04-01` belongs on requests that use permission policies in Claude Managed Agents. Permission policies are the settings (`auto`, `always_ask` and `always_allow`) that control which agent, MCP and custom tool calls can run. They are in beta on every model, so the header requirement is the same whether an agent runs on `claude-sonnet-5-6` or `claude-opus-4-8`. On Claude Platform, beta headers are the mechanism that opens experimental features and new model capabilities ahead of their arrival in the standard API.